**I'm hooking the TypeScript Managed Agents MCP server up to claude.ai. My plan is to deploy first, confirm the connector works, and restrict which agents it can reach afterward. Is that order fine?**

No, the project asks for the opposite order. For the HTTP path, which is the one claude.ai uses, the CLAUDE.md of the MCP server (TypeScript) × Claude Managed Agents quickstart in anthropics/claude-quickstarts says not to skip the "What the token can reach" section and to get `ALLOWED_AGENT_IDS` set before anything is deployed. The README describes this server as remote control over every agent the server's credentials can reach. Read that section, set `ALLOWED_AGENT_IDS`, and only then deploy and add the connector.